A change that an Owner has just saved in the claude.ai console may not show up at once in a Claude Code session that is already running. The client gets the update on its hourly polling cycle, or the next time it starts. This timing follows from how server-managed settings work on Claude for Teams and Claude for Enterprise plans: one fetch from Anthropic's servers at startup, then a refresh every hour while the session lasts.